**PEP 723 inline metadata for Python scripts in Agent Skills**

PEP 723 defines a standard format for inline script metadata in Python. A self-contained script in an Agent Skill's `scripts/` directory uses it to declare dependencies in a TOML block, written in comments between `# ///` markers.

```python
# /// script
# dependencies = [
#   "beautifulsoup4",
# ]
# ///
```

The recommended command, `uv run`, creates an isolated environment, installs the declared dependencies and runs the script. `pipx run scripts/extract.py` supports PEP 723 as well.

```bash
uv run scripts/extract.py
```